**`claude --version` after a specific-version install**

`claude --version` prints the version of Claude Code that is installed. After the native installer has been given a specific version number, the command's output shows exactly that number followed by the product name. For example, on macOS, Linux, or WSL:

```bash
curl -fsSL https://claude.ai/install.sh | bash -s 2.1.89
claude --version
```

The second command reports `2.1.89 (Claude Code)`, which confirms that the requested release was the one installed.